The sandbox runtime, the dev container, and a custom container are three environments that can hold the entire Claude Code process. Running Claude Code inside any of them places its built-in tools, MCP servers, and hooks behind a single operating system boundary. The sandboxed Bash tool alone cannot do this, because it restricts only Bash, PowerShell, and Monitor tool commands. The sandbox runtime, distributed as `@anthropic-ai/sandbox-runtime`, is a beta research preview.